The web search tool on Claude Platform lets Claude search the web and cite the results it finds. It is a server tool, meaning the Claude API runs the search internally and the developer does not handle execution. A request enables it with an entry in the `tools` list, such as this one for the basic version:

```json
{"type": "web_search_20250305", "name": "web_search", "max_uses": 10}
```

In the response, the call appears as a `server_tool_use` block, and its result comes back as a `web_search_tool_result` block paired by `tool_use_id`.